Product counsel should be brought in when the processing being triaged is a new product feature or launch, and the route offered is `/product-legal:launch-review`, described as detecting the privacy component and routing back to the privacy plugin. Claude is told to raise this referral, and the separate AI governance referral, only where each is actually relevant, so the pair is not attached to every result as boilerplate. Both rules come from the use-case-triage skill of the privacy-legal plugin in Anthropic's claude-for-legal repository.